**Which Claude Code skill to turn off first**

Highest context cost first is the order to follow when trimming skills in Claude Code. Suppose several skills turn out to be unused and you have time to handle only one or two: pick the ones that take up the most context. The ranking applies only to skills that come with a stated place to turn them off. Both that location and the cost figures come from the `/skill-doctor` report, which needs Claude Code v2.1.252 or later.